**What's the least code I can write to answer Inference hooks requests in Python?**

For Inference hooks (Claude Enterprise only), your AI security server must return a verdict to Anthropic's `POST`. The minimal version reads the whole body, since transcripts can be megabytes, then replies HTTP 200 with JSON `{"action": "allow"}`. This uses Python's standard library:

```python
from http.server import BaseHTTPRequestHandler, ThreadingHTTPServer


class VerdictHandler(BaseHTTPRequestHandler):
    protocol_version = "HTTP/1.1"

    def do_POST(self):
        self.rfile.read(int(self.headers.get("Content-Length", 0)))
        verdict = b'{"action": "allow"}'
        self.send_response(200)
        self.send_header("Content-Type", "application/json")
        self.send_header("Content-Length", str(len(verdict)))
        self.end_headers()
        self.wfile.write(verdict)


ThreadingHTTPServer(("", 8000), VerdictHandler).serve_forever()
```

Setting `protocol_version = "HTTP/1.1"` keeps the connection open between verdicts. The server allows everything, unsigned requests included, so add signature verification before enforcing.